A new moderation engineer hand-wrote a rule for "the ad must show the helpline," and now every ad that shows the helpline gets rejected while the ones missing it pass.

He wrote the requirement where the violation belongs. In the JSON rule language of the Claude Cookbook guide "Content policy enforcement with Claude," a rule's `when` condition describes the breach. A rule firing means the policy was broken, the same convention linters and firewall rules follow, so an evaluation trace reads "fired because X."

A required element is therefore written as a negation. The guide's synthetic helpline rule does it like this:

```json
"when": {
  "not": {"field": "disclaimer_text", "op": "regex", "value": "1-800-GAMBLER"}
}
```

The condition is true when the extracted disclaimer text lacks the helpline, and that is when the rule fires. The rule illustrates the pattern and does not represent a real advertising requirement.